Platform settings mutations in TRES Finance identify a wallet by `internalAccountId`, so when a user supplies a wallet address, the ID has to be looked up first. The lookup returns an `id` field, and that value is the one to pass as `internalAccountId`; the account's `name`, `identifier` and `parentPlatform` can be fetched alongside it. The tres-settings-management skill in the TRES Finance plugin for Claude Code performs this step with the `internalAccount` query:

```graphql
internalAccount(identifier: "0x...") { results { id name identifier parentPlatform } }
```